**How to resend a stored conversation on Claude API version `2026-10-21` with the Python SDK v2**

An application that saves past turns and sends them back to Claude needs its history to satisfy the newer version's rules. These steps assume version 2.0.0 of the `anthropic` package.

1. **List every place the history goes.** The rules hold for `POST /v1/messages`, for token counting, and for each request in a Message Batch created with `2026-10-21`. Clean the history once, before any of those calls.

2. **Relocate documents.** A `document` block that is a direct part of an `assistant` message triggers a 400 error. Put it in a `user` message. Nested documents are fine, for instance one inside a web fetch tool result that Claude returned.

3. **Strip citations from user turns only.** A `text` block in a `user` message can't carry a non-empty `citations` array, and that includes text within a `search_result` block. Claude's earlier replies in `assistant` messages may keep their citations. Documents and search results may keep `"citations": {"enabled": true}`.

4. **Rebuild messages as dicts.** `MessageParam` is now a union of per-role types, so `MessageParam(role="user", content="Hello")` raises a `TypeError`, as does subclassing it. `BetaMessageParam` behaves the same way. Dict literals work unchanged, both names remain usable in annotations, and a custom class can inherit from a role type such as `UserMessageParam`.

5. **Branch on the role.** A dict built from a variable that might be either role fits no member of the union. Only the type checker objects, and one literal per role resolves it:

```python
def to_message(role: Literal["user", "assistant"], text: str) -> MessageParam:
    if role == "user":
        return {"role": "user", "content": text}
    return {"role": "assistant", "content": text}

history: list[MessageParam] = [
    to_message("user", "Hello"),
    to_message("assistant", "Hello, how can I help?"),
    to_message("user", "Summarize our chat."),
]
```